# `endpoint.url_validation` in the Zoom plugin's manual RTMS example

`endpoint.url_validation` is Zoom's webhook URL validation challenge. When it arrives, the manual WebSocket example in the Zoom plugin's RTMS skill (anthropics/knowledge-work-plugins) takes `payload.plainToken`, computes an HMAC-SHA256 of it keyed with the secret token from `ZOOM_SECRET_TOKEN`, and encodes the result as hex. It returns JSON holding the original `plainToken` and the hash as `encryptedToken`.

```javascript
if (event === 'endpoint.url_validation') {
  const hash = crypto
    .createHmac('sha256', SECRET_TOKEN)
    .update(payload.plainToken)
    .digest('hex');
  return res.json({ 
    plainToken: payload.plainToken, 
    encryptedToken: hash 
  });
}
```